**Questions and answers: memory tool entries in `anthropic_beta_bedrock_agent`**

*Where does the Anthropic Terraform provider report per-tool memory settings for an agent on Amazon Bedrock?*
The provider, which is in public beta, has a data source named `anthropic_beta_bedrock_agent` that reads a Managed Agents agent on Amazon Bedrock. Memory tool entries appear in the list `tools.memory_toolset_20261030.configs`.

*Why might that list be empty?*
The list holds the entries that the request sent. A request that sent none produces an empty list.

*Is the list sorted?*
Entries follow the order of the request that sent them.

*What does one entry contain?*
It has four attributes, all read-only: `enabled` (Boolean), `name` (String, the memory tool identifier), `permission_policy` (the permission policy for tool execution) and `type` (String).

*How do `name` and `type` differ?*
Their values do not differ, since `type` holds the same value as `name`. Each can be "memory_list", "memory_read", "memory_search", "memory_write", "memory_str_replace", "memory_append" or "memory_delete", seven values in all.

*What is inside `permission_policy`?*
There are three read-only nested attributes, named `always_allow`, `always_ask` and `auto`, and the schema shows no fields inside any of them. The `permission_policy` under `tools.memory_toolset_20261030.default_config` has those same three nested attributes.